With a few minutes left in the StockPilot workshop, a data analyst named Tomás finishes restructuring the inventory agent. He does not know what to type so that Claude will help him turn his work in.

Ordinary phrases are enough. The submit-solution skill in the GitHub repository anthropics/cwc-workshops, a set of instructions that walks an attendee through committing their work and opening a pull request (PR), states its triggers in its description: "Invoke when the user says "submit", "I'm done", "open a PR", or asks how to share their solution."

Tomás can write "I'm done", or he can ask how to share what he built, and either one matches the description. The skill then has Claude start with three questions about his workshop experience before it touches git.